While reviewing a long Claude Managed Agents run, a developer may need to know at what point the history was replaced by a summary to fit the context, and how much got squeezed in the process. The session's events answer both. The summarization is signaled by an `agent.thread_context_compacted` event, and the amount squeezed can be read from that event's `pre_compaction_tokens` field.